# How to Set Up Claude Cowork for an Offer Package

These steps prepare Claude Cowork to build an offer package for a finalist, meaning a candidate email, a filled offer, and an HTML deck.

1. **Add the Human Resources plugin if you can.** It supplies recruiting skills as a starting point. When your admin manages plugins and this one isn't available yet, move on, since the prompt in step 5 runs without it.
2. **Connect your tools.** A connector lets Claude work directly with one of your systems. Add one for each tool you want Claude to use. Permissions and access remain under your control.
3. **Build a working folder.** Drag the candidate summary, your offer letter template, the comp approval, and the benefits one-pager into a single folder on your machine, such as `Hiring / Senior-PM-Growth / offers`. Then give Claude access to that folder in the Claude desktop app. Because Claude reads those files, the offer and deck quote your real terms. The filled offer, the email draft, and the HTML deck are written back into the same folder.
4. **Create a project if offers are routine.** A project made from the role's offers folder keeps your templates and tone attached.
5. **Send the prompt** with the folder set in Cowork's chat bar:

```
Put together the offer package for our finalist. Fill out the offer fields for my review, draft a warm email to the candidate that sets up the call, and build a short HTML presentation I can screenshare on the offer call covering the role, the numbers, and why we're excited about them.
```

When Claude finishes, open the working folder to find the three outputs beside the files they were drawn from.